Uploading images and documents, asking about their contents, pointing to a particular file, and adding or deleting material whenever needed all continue to work after a Claude project grows past its context window limit. What users chiefly notice is Claude running a project knowledge search tool to locate relevant information in the uploads. That visible search is the main difference in a project using retrieval augmented generation (RAG), a feature of the Pro, Max, Ultra, Team, and Enterprise plans.